**Textbook passage: the boundaries of the Rate Limits API**

A useful way to learn an administrative interface is to map where it stops. The Rate Limits API, part of Anthropic's Admin API, has four edges.

*Level.* Limits are readable for the organization and for each of its workspaces, and the data matches the Rate limits page in the Claude Console. Writing is offered at the workspace level: automation can set a workspace's limits and clear them again, which removes the need for hand edits in the Console.

*Product.* The endpoint `/v1/organizations/rate_limits` reports organization-level limits for the Messages API and its supporting resources. Each entry is a rate limit group. Some groups hold models, and the others cover the Message Batches API and the web search tool. Claude Managed Agents and other products are absent from the list. A caller interested in one type of group restricts the list with the `group_type` query parameter.

*Origin.* An override is a limit value stored on the workspace itself. A default call to the workspace endpoint returns overrides and nothing else, so the `source` field on every value reads `{"type": "workspace"}`. That default suits an audit, where the question is whether stored overrides equal what provisioning automation expects.

*Platform.* Customers of Claude Models on Google Cloud (Anthropic managed) can call the endpoints that read limits. Their requests go to the platform's base URL with the platform's credentials, in place of `https://api.anthropic.com` and an Admin API key.

*Exercise.* A team wants to see its Claude Managed Agents limits next to its web search limits. Which of the two can `/v1/organizations/rate_limits` supply? Only the web search tool's group is returned.